Staff at a charity draft donor letters with Claude Sonnet 5 and escalate major appeals to Claude Opus 5. Phone calls interrupt them unpredictably. A volunteer developer proposes a background worker that sends tiny requests during those calls so the long style guide stays cached.

These are keep-alive requests, which refresh the 5-minute prompt cache. Anthropic measured them with `max_tokens: 1` against the 1-hour cache duration on August 23, 2026:

- Claude Sonnet 5 saved 7.7% with 5% of turns paused and cost about the same with 10% paused.
- Claude Opus 5 showed no measurable difference at either share.
- Both models cost more when a pause of 6 minutes or more preceded every turn.

On these two models the setting to use is the 1-hour duration, so the charity can choose it and skip the worker.